**Q: We're deploying two manifests for the Claude Office add-in, both on Bedrock. One uses our own Entra app and the other uses Anthropic's. Which client ID does AWS get?**

Both, and in two places. The Bedrock setup in the claude-for-msft-365-install plugin has you pass the two IDs when creating the OIDC provider with `aws iam create-open-id-connect-provider`:

```bash
--client-id-list "<id1>" "<id2>"
```

The trust policy of the `ClaudeBedrockAccess` role also needs them, as an array for the value of its `aud` condition:

```json
["<id1>", "<id2>"]
```

The add-in signs in as whichever app its manifest uses, so an ID token's `aud` is that app's client ID, and AWS rejects it unless it is listed. Anthropic's app ID is `c2995f31-11e7-4882-b7a7-ef9def0a0266`, and yours is the manifest's `graph_client_id`.